Linking a workspace to a customer-managed encryption key (CMEK) is a change to the workspace, so the Claude Admin API handles it as a workspace update rather than as a call on `client.beta.organization.external_keys`. Take the `ekey_...` ID of the external key and the ID of the target workspace, then make this Python SDK call: `client.beta.organization.workspaces.update("<workspace-id>", external_key_id="ekey_...")`.